The `index is temporarily unavailable` response is a transient 503 from the Compliance API local session endpoints, where local sessions are those run on users' machines. Its type is `overloaded_error`, and its full message is:

```text
The local-sessions index is temporarily unavailable. Try again shortly.
```

Session listings are briefly out of reach because of load or a backend condition. Resend the request with exponential backoff and keep the same `page` cursor, since the failed call returned no data.